Swapping only the model ID can break a computer use agent. If it was written for Claude Sonnet 5, Claude Opus 5, or Claude Opus 4.8, 4.7, 4.6, 4.5 or 4.1, its tool version, for instance `computer_20250124` or `computer_20251124`, is one that Claude Opus 5.6 refuses. The model supports computer use through `computer_toolset_20260801`, and any earlier version gets a 400 response. On the Claude API, look for the rejected type in an error message that starts with `'claude-opus-5-6' does not support tool types:`.